An engineer who needs one Slack channel's complete token subject in Claude Tag finds it in the console, on the channel's **Advanced** tab. One who wants the part shared by all of the organization's agents needs this shorter string instead:

```text
wimse://identity.anthropic.com/org/<your organization ID>/agent/
```

Any of the Federated agent access dialogs shows it, whether **Connect an authorization server**, **Connect a Google Cloud identity**, **Connect an AWS role**, or **Connect a gateway**, under the label **Subject prefix**.